A tech lead wants one package that holds her team's style rules, offers a couple of tasks developers can ask for, and reaches the service where their code lives. The standard template in the create-cowork-plugin skill has that shape. The skill is part of the cowork-plugin-management plugin in Anthropic's knowledge-work-plugins repository, and the template is a sample plugin called `code-quality` in `references/example-plugins.md`. It combines domain knowledge, user-initiated actions and external service integration.

```
code-quality/
├── .claude-plugin/
│   └── plugin.json
├── skills/
│   ├── coding-standards/
│   │   ├── SKILL.md
│   │   └── references/
│   │       └── style-rules.md
│   ├── review-changes/
│   │   └── SKILL.md
│   └── fix-lint/
│       └── SKILL.md
├── .mcp.json
└── README.md
```

Of its three skills, `coding-standards` carries the conventions, while `review-changes` and `fix-lint` are actions that a user requests. The `.mcp.json` file at the plugin root configures the external connection, which in this sample is GitHub.